**Q: I thought Claude's PR review was set-and-forget, but we're drowning in tiny style comments. What upkeep does it need?**

It needs a monthly tuning pass by the tech lead. The first part is rating findings so the reviewer improves. The second is capping the volume of Nits, the minor findings such as style and naming, in `REVIEW.md`, the review policy at the repo root. Generated paths and anything CI already enforces are excluded. These lines from an example `REVIEW.md` show the cap and the exclusions:

```markdown
## Cap the nits
Report at most five nits per review; summarize the rest as a count.
## Do not report
Generated files under src/gen/ and anything CI already enforces.
```

The ratings are logged in the PR history along with findings, fixes and approvals.